`ThinkingConfigParamOfEnabled`, called as `anthropic.ThinkingConfigParamOfEnabled(N)`, is the Anthropic Go SDK route to thinking (Claude's internal reasoning) on Claude models older than Opus 4.6 and Sonnet 4.6. `N` is a fixed budget in tokens. It has two limits in the Claude API: a minimum of 1024, and a value less than the request's `MaxTokens`. With `MaxTokens` at 16000, a budget of 4096 satisfies both.

```go
MaxTokens: 16000,
Thinking:  anthropic.ThinkingConfigParamOfEnabled(4096),
```